One value from a Kubernetes install of self-hosted Claude Managed Agents has to be kept outside the cluster as well as in it. The server encrypts the credentials it stores, so a database that you restore later needs the key that encrypted them. That key is generated with `openssl rand -base64 32`, and the server receives it from the `cma-server-keys` Secret under the name `CMA_STORE__CREDENTIALS_ENCRYPTION_KEY`.